Both `login_hint` and `prompt=select_account` come from OpenID Connect, and neither lets an app choose the Claude account for Linked billing approval (beta, Claude API). The approval page goes by the account signed in to the browser. When that's the wrong one, such as a personal account in place of a work account, the fix is on the page itself: it displays the signed-in account and lets the person switch.